Must a JSON schema for structured outputs be written by hand when the shape already exists as a Rust type, say a struct for a recipe? Not with Anthropic's beta Rust SDK for the Claude API, which can derive the schema from your own types. The ability arrives through one of the crate's optional Cargo features, and the one to turn on is `schemars`:

```bash
cargo add anthropic --features schemars
```